Can a quick upfront prompt fix make a cheaper Claude model or effort setting pass an eval it had failed? No measurement settles that. The recovery that was observed followed a deeper, transcript-driven cleanup in round 3 of the prompt climb. The only support for the lighter approach is indirect: in an earlier program, configurations with audited prompts far outscored swap-only configurations on the same eval. The lighter approach in question is the mechanical audit that precedes the model × effort grid.